Tomás operates the machines that run his team's Claude Code sessions. When he takes a host out of service, the runner on it gets a SIGTERM signal and drains, and he wants the server to record that exit as a host being drained. Claude Code 2.1.271 added a flag for this:

```
claude self-hosted-runner --drain-marker-file <path>
```

He points `<path>` at a marker file. If that file exists at the moment of a SIGTERM drain, the runner reports its exit to the server as a host drain. His procedure is therefore to make sure the file is there before the signal arrives. The report serves telemetry only, so the flag affects how the exit is recorded.